**My system prompt includes the current time, and I regenerate the tool list per call. Problem for credit retries?**

*I rebuild every request from scratch, including the retry after a refusal.*

Yes, if either one comes out different. To redeem a fallback credit token (the beta Claude Messages API discount for retrying a refusal on another model), the retry must repeat the refused request's prompt, tools, and thinking blocks exactly. A fresh timestamp changes the prompt, and an added or edited tool definition changes the tools.

Keep the original request and resend it to a permitted fallback model with `fallback_credit_token` and the `fallback-credit-2026-07-01` beta. If `fallback_has_prefill_claim` is `true`, you can append the refused content as one final assistant message to continue it. A token that fails returns a 400 error by default.